A startup's technical lead must decide whether an agent can get through eight very long documents in one sitting and still have a small working context for the final write-up.

The Claude API offers three features for this that can be layered. Tool-result clearing drops old tool output, compaction summarizes the conversation, and the memory tool stores notes outside the window. With all three active, the Claude Cookbook's research agent (March 20, 2026) read eight review files on model organisms and completed in 13 turns. Its recorded peak context was 169,938 tokens, its final context was 13,749 tokens, and it logged 10 context events, meaning clearing or compaction firings.

The run passed `betas=["context-management-2025-06-27", "compact-2026-01-12"]` and listed the `clear_tool_uses_20250919` and `compact_20260112` edits in `context_management`. Its triggers were tuned for demo visibility, so the lead should choose thresholds from how her own agent's context grows.